To change a figure or ask about it, a researcher can place an annotation on it, after which an agent reads the generating code and makes the edit itself. The same workspace previews rendered Markdown and LaTeX for write-ups kept next to the analysis, and it opens genomic tracks, alignments, proteins, chemical structures and PDFs natively without installing anything more. These capabilities belong to Anthropic's Claude Science, which is in beta.